Ravi coordinates software for a film festival and is assembling a team of AI assistants on AWS. For one member he has only an ID, for another he wants a particular version, and he also wants to list the assistant he is configuring. He asks whether all three fit in one list.

They do. In the beta Claude Managed Agents API for Amazon Bedrock, that list is the multiagent roster, and each entry in a request (`BetaManagedAgentsBedrockMultiagentRosterEntryParams`) can be an agent ID string, a versioned agent reference, or `self`.

A resolved roster entry is a `BetaManagedAgentsAgentReference`, an agent reference with a concrete version:

```
type: "agent"
id: string
version: number   (int32)
```

Ravi's code reads `id` and `version` from each resolved entry to see exactly which agent version is on the roster.